After an experiment with a new date parser goes badly, Sam wants the project back as it was an hour ago. He runs `/rewind` in Claude Code to restore the code to a checkpoint, gets a message, and needs to know whether the undo happened.

A `/rewind` code restore can produce two messages with different meanings:

* `Restored the code, but skipped N files` is a warning. Claude Code skipped one or more tracked paths instead of writing or deleting through them, and the skipped files were left untouched.
* `No files were restored` is an error. Claude Code restored nothing.

Sam's message begins `Restored the code, but skipped 2 files` and lists `packages/ui/button.ts` and `packages/ui/theme.ts`. Those two files stayed as they were, so he examines them separately. With the error, he would need to treat every change as still in place.